A travel booking site uses Claude Opus 4.8 in two places. A nightly batch writes summaries of hotel reviews, and its bill has grown too large. A live search box turns a typed phrase into a destination label, and any delay there annoys customers.

Both problems map to the effort parameter, which trades intelligence for speed and lower token spend. On Claude Opus 4.8, `medium` suits cost-sensitive use cases that need fewer tokens and can give up some intelligence in exchange. The review summaries are a candidate for it.

The `low` level has a narrower role. It should be reserved for short, scoped tasks and for latency-sensitive workloads that are not intelligence-sensitive. Labeling a search phrase fits that description. A feature whose value rests on careful judgment would not, since most intelligence-sensitive work on Claude Opus 4.8 calls for at least `high`.